**Extra time for a model may not cover the terms**

Getting more time to verify which customers qualify for zero data retention (ZDR) on one model doesn't guarantee that everything can wait. Your company might have to accept the **Platform Zero Data Retention terms** earlier than the extended deadline. The extension applies only to the model Anthropic named; for other covered models on Claude Platform, the eligibility steps stay due before ZDR is offered. Such an extension is the later date that Anthropic gives for a specific model.